Priya maintains a small Python service that answers questions about her bakery chain's inventory. She wants to expose it over HTTP as a Model Context Protocol (MCP) server that only signed-in staff can use, and she needs to know what belongs in her fresh virtual environment.

An OAuth-protected MCP server in Python that checks JWT access tokens signed with RS256 uses three packages. The MCP Python SDK (`mcp`) runs the server, HTTPX2 fetches the authorization server's metadata, and PyJWT verifies the tokens. PyJWT has to be installed with its `crypto` extra, because RS256 needs it.

```bash
pip install "mcp>=2.2" "httpx2>=2.5" "pyjwt[crypto]>=2.14"
```

The `mcp>=2.2` floor matters. The SDK's `validate_token_resource` setting requires version 2.2, and earlier versions ignore it.